**Federation profile: how its workspace is resolved in Terraform**

A federation profile gets its workspace from its federation rule when the Anthropic Terraform provider uses it as a credential. For a rule with one workspace, the provider acts there. For a rule that covers several workspaces or all of them, the `workspace_id` setting inside the profile file picks one; the provider block's `workspace_id` argument does not. The exception is a profile whose only OAuth scope is `org:admin`, which the provider classes as an organization-level credential.